Credits and seats for a Claude for Government organization (a workspace with its own users and settings) come from one place only, its billing account. An organization cannot be funded by two such accounts, since each is tied to exactly one. An agency that wants several organizations funded from a common credit and seat pool can still have that, because multiple organizations may be linked to the same billing account.